**Themes for messages in the Claude Code Desktop app**

A theme can style messages in the Claude Code Desktop app, changing their bubbles and their font. For a mod author, this is an alternative to writing a `ui.render` hook, the hook a mod normally uses to change what Claude Code draws at sites such as `UserMessage` and `AssistantMessage`. When bubbles and font in the Desktop app are all that should change, the theme does it with no such hook.